**Specification: role drop-downs in an internal access portal for Claude**

The portal shows a role picker whenever a manager grants access. The options depend on what is being granted, so the picker must not reuse one list everywhere.

*Workspace picker.* It offers four values, each beginning with `workspace_`: `workspace_user`, `workspace_developer`, `workspace_admin` and `workspace_billing`. A value without the prefix fails form validation.

*Claude Enterprise (claude.ai) organization picker.* It offers `user` and `managed` only. Enterprise organizations have their own role set, distinct from the roles of Claude Console organizations, and these two are the ones the API can assign. Console values such as `developer` or `billing` never appear in this list.

*Backend credential for Enterprise.* The portal stores a scoped key that the organization's primary owner creates in claude.ai, not an `sk-ant-admin` key. The same kind of key, given the matching scopes, covers each Enterprise screen:

- members and invites;
- groups and group members, with both read and write;
- custom roles, which the portal displays as read-only because the endpoints are reads (scope `read:members`);
- spend limits;
- usage and cost analytics (beta, scope `read:analytics`) and the Claude Enterprise Analytics API.

*SDK access.* Current SDK releases place these calls under `client.beta.organization`, with the accessors `.rbac_groups`, `.rbac_roles`, `.spend_limits` and `.analytics`. The portal pins a current release for that reason.